"The enterprise AI transformation guide for retail," published by Anthropic, says that the path to AI transformation remains unclear for many retail leaders, and it lists four obstacles. Technology stacks are fragmented across e-commerce platforms, point-of-sale systems, inventory management, CRM (customer relationship management), and marketing automation. Seasonal demand volatility makes ROI (return on investment) difficult to predict. Automation sits in tension with the "human touch" in customer service. Finding talent that understands both retail operations and AI capabilities also remains challenging.